Logging middleware for a tax-form walkthrough app recorded only two numbers per call, tokens in and tokens out. The developer wanted a third, the amount spent on reasoning, and had begun guessing it from response times.

The Claude API reports it directly. With thinking, Claude reasons before it answers, and the count sits one level down in the `usage` object:

```json
{
  "usage": {
    "input_tokens": 64,
    "output_tokens": 505,
    "output_tokens_details": {
      "thinking_tokens": 163
    }
  }
}
```

In this response, 505 is the output count that is billed. The 163 is the portion of those 505 tokens that went to thinking, so the two numbers shouldn't be added. The app streams its replies, which affects where the middleware has to look: `output_tokens_details` arrives only in the final `message_delta` event, so the logger must wait for that event before it writes the row.